**`extraKnownMarketplaces` and `enabledPlugins` in Claude Code managed settings**

These two keys work as a pair when an administrator pre-installs Claude Code plugins for a fleet. `extraKnownMarketplaces` registers a marketplace, meaning a catalog of plugins, on each machine. `enabledPlugins` lists the plugins that Claude Code should install and enable from that marketplace. Both belong in managed settings, the policy that every machine in the organization reads.

```json
{
  "extraKnownMarketplaces": {
    "your-marketplace": {
      "source": { "source": "github", "repo": "your-org/your-marketplace" }
    }
  },
  "enabledPlugins": {
    "deploy-helper@your-marketplace": true
  }
}
```